**The `autoMode` settings block**

`autoMode` is a settings block in Claude Code that configures the classifier behind auto mode, the permission mode that screens tool calls in place of routine prompts. Through it you tell the classifier which repos, buckets, and domains your organization trusts, and as a result it stops blocking routine internal operations against them. The block is also where rules that apply across projects belong, such as trusted infrastructure or organization-wide deny rules.